A wedding-planning site has a PHP front end and a Python job that drafts seating notes, both on one host. The host's environment variables point at the production Google Cloud project, so the developer has been editing them by hand before each staging run.

Passing the values in code ends that chore. In the beta SDK clients for Claude Models on Google Cloud (Anthropic managed), a value given to the constructor wins over the environment. The spelling differs by language:

| Language | Project | Workspace |
|---|---|---|
| Python, Ruby | `project` | `workspace_id` |
| TypeScript, PHP | `project` | `workspaceId` |
| Rust, on `google_cloud::ClientBuilder::from_env()` | `.project()` | `.workspace_id()` |

The PHP code therefore uses `workspaceId`, while the Python job uses the underscore form:

```python
from anthropic import AnthropicGoogleCloud

client = AnthropicGoogleCloud(
    project="weddings-staging",
    workspace_id="wrkspc_...",
)
```